**Which Anthropic address list matches a given connection**

When an Anthropic service opens a connection to a system you run, for example an MCP server, the traffic leaves Anthropic, so the relevant list is the outbound IP addresses. When your own network opens a connection to the Claude API, Claude Console, or claude.ai (Team and Enterprise plans included), the traffic arrives at Anthropic, and the inbound IP addresses apply. Anthropic keeps both lists fixed and gives notice before changing them. Some traffic falls outside these lists and uses different addresses.